**Resuming requests in the Message Batches API**

A resuming request continues a Claude turn that paused under Resumable Messages (beta header `resumption-2026-10-08`). It goes in a new batch, carries the resumption token, and isn't streamed, since batches don't support streaming.

```json
"resumption": { "type": "enabled", "token": "Er0BCkYIBxgC..." }
```

The request ends with one `assistant` message containing the `content` blocks (`Content` in C# and Go) from every response in the turn. If no block is complete yet, leave that message out. Check the new results for another pause, and resubmit until the turn ends.